A customer success manager is fed up with re-explaining his team's goals every time he asks an AI for advice. Betty Woods, Scaled Success Lead for Global Programs at Miro, avoids that with a project in Claude Cowork that holds her standing context. She told Anthropic she loaded it with her team's entire strategy, how the work connects to specific OKRs, and her communication styles for Slack versus email versus LinkedIn. Woods uses Cowork as a thought partner about 80% of the time, and her typical input is a brain dump: "Here's the problem I'm trying to solve, and here's what I'm thinking. What do you recommend?" Because of that deep context, she said, what comes back is usable right away, and she only really spends time refining when crafting specific messages.